The Modal connector for Claude, which lets Claude work directly with a user's Modal workspace, provides six tools. Its Claude marketplace listing names them as follows:

```
modal_docs_fetch
modal_docs_list
modal_docs_search
modal_environment_info
modal_exec_bash
modal_exec_python
```

Three of the names begin with `modal_docs_`, two begin with `modal_exec_`, and the remaining one is `modal_environment_info`.